Pressed for time, an IT administrator at a media firm copies a prewritten launch email for Claude Code and is about to send it unchanged. A colleague spots "[Owner name]" and "[module]" still sitting in the text, and says the message sounds like a vendor wrote it.

That email comes from the Claude Code communications kit in the Claude Help Center, and everything in the kit is draft copy, not finished copy. Three edits come before sending. He rewrites each message in his organization's voice. He swaps the example tasks for real bugs and modules from the firm's own codebase, such as its video-upload module. He replaces every [bracketed placeholder] with a real name, link or team. According to the kit, the announcements that actually drive adoption are the ones that read as if someone at the company wrote them.